"Audit thoroughly" is the first key security consideration for Agent Skills, which package instructions and optional resources for Claude. The review covers all bundled files: `SKILL.md`, scripts, images and any other resources. The reviewer looks for unusual patterns, for example unexpected network calls, file access patterns, or operations that don't match what the Skill claims to do. Skills should come from trusted sources, meaning yourself or Anthropic. When one from an untrusted or unknown source has to be used anyway, complete this audit before use and apply extreme caution.